A developer at a logistics firm maintains a server that gives Claude tools for looking up shipments. She wonders whether the same server could also hand Claude its own skills, so that tools and skills arrive from one place.

Anthropic's Claude changelog answered this on November 24, 2026, when it announced Skills over MCP in beta. With this feature, an MCP server can deliver its own skills alongside the tools it already provides. The entry is titled "MCP servers now deliver skills" and is marked Beta. Her shipment server can therefore bring skills to Claude as well as tools. If her colleagues are Team or Enterprise members who sign in with /login, the feature is off for them until an admin turns it on.